Test cases for the Claude Cookbook tool evaluation notebook (published September 10, 2025, Python) are written in XML. Every `<task>` element needs a `<prompt>` child and a `<response>` child holding the expected answer, and a task missing either one is skipped. Surrounding whitespace is stripped from both texts. Tasks are located with `root.findall(".//task")` through `xml.etree.ElementTree`, applied to a trusted local file. A file that fails to parse produces a printed message and no tasks:

```python
except Exception as e:
    print(f"Error parsing evaluation file {file_path}: {e}")
    return []
```

The function doing this work is `parse_evaluation_file`.